Keeping matters separate during NDA triage depends on one setting: files belonging to another matter are off limits to Claude unless `Cross-matter context` is `on`. Within the active matter, `matter.md` supplies context and overrides, and results are saved under `~/.claude/plugins/config/claude-for-legal/commercial-legal/matters/<matter-slug>/`. These instructions apply only when matter workspaces are enabled, and they come from the `nda-review` skill in the commercial-legal plugin of Anthropic's claude-for-legal GitHub repository.